**Q: Users finish the browser login for our bootstrap server, then Claude Desktop on 3P rejects the callback because of its referrer. How do I fix it?**

Start with the app log, which names the host that was rejected. The app accepts the authorization URL's host as the referrer of the sign-in callback, and other hosts are accepted when they are listed in `additionalRedirectReferrerHosts`, an attribute of the `bootstrapOidc` key that describes your OpenID Connect provider.

Add the hostname from the log to that attribute. The value is one string of space-separated hostnames, shown here with placeholders:

```json
{ "additionalRedirectReferrerHosts": "login.example.com mfa.example.com" }
```

Make the edit in your MDM profile or the local configuration file. In an MDM profile, the attribute goes inside the single JSON string that holds all of `bootstrapOidc`.